A QA tester for a university's admissions site is writing test cases for a shared browsing feature. The developers copied their token code from a sample, and he wants to know how long each token lasts.

If they followed the Zoom plugin's get-started guide for the Zoom Cobrowse SDK, in Anthropic's knowledge-work-plugins repository, the answer is one hour. The example function `generateCobrowseToken(userId, userName, roleType)` computes two time values for the JWT (JSON Web Token):

```javascript
const iat = Math.floor(Date.now() / 1000);
const exp = iat + 3600; // 1 hour
```

The `iat` value is the current time in seconds, and `exp`, the expiry, is `iat + 3600`. Since 3600 seconds is one hour, the example Cobrowse token is valid for that long. The figure describes the guide's example, so he should confirm that the team's code kept it.